# Verification programs and how they reach Claude Console workspaces

Anthropic runs several verification programs, of which the Cyber Verification Program is one example, and it also offers access to models that might not be generally available. An organization obtains either by applying. Anthropic's Verification Portal is the place to see which programs are available to the organization and to submit an application for one.

Approval is followed by a second stage. Once the application has been approved, Anthropic issues a "program" to the organization. Holding the program does not yet let anyone use it: it has to be assigned to a group of people inside the organization first.

In the Claude Console, the unit that a program applies to is the workspace. The program belongs to the organization as a whole, and it reaches individual workspaces in one of two ways:

- **Automatically.** Some programs, the Cyber Verification Program among them, apply to every workspace that meets their requirements.
- **By assignment.** Other programs need workspaces to be assigned to them.

Both kinds share one limit. A program covers only the API traffic that comes from workspaces meeting its requirements. Consider an organization with two Console workspaces that has been issued the Cyber Verification Program. If the first workspace satisfies the program's requirements and the second does not, the program applies to API requests from the first workspace and does not apply to requests from the second, even though both workspaces are part of the same approved organization. The word "automatically" therefore describes how qualifying workspaces are included, and a workspace with an unmet requirement stays outside the program until that requirement is fixed.